The `status` skill in Anthropic's legal-clinic plugin (repository anthropics/claude-for-legal) gives Claude an ordered workflow. Claude is told first to load the plugin's configuration file, which supplies the supervision style, plain-language standards and jurisdiction:

```
~/.claude/plugins/config/claude-for-legal/legal-clinic/CLAUDE.md
```

Next come reading the case notes for the facts and generating the summary for the audience the student specified (client, internal or court). The last step is supervision routing per audience, under which client-facing and court-ready drafts usually flag.